Scoring Claude's ticket classifications requires the known intent of each test case next to the predicted one. In Anthropic's Python example, a prediction is correct when both strings are equal after stripping, computed as `correct = actual_intent.strip() == intent.strip()`. That result comes back with the summary, the intent and the API call's token usage from the evaluation version of `classify_support_request`:

```python
summary, intent, correct, usage = classify_support_request(ticket_contents, actual_intent)
```